# Chat transcript: "Is our key doing anything yet?"

Two engineers discuss customer-managed encryption keys (CMEK) on Claude Platform, where a key in their own key management service (KMS) wraps the data keys that encrypt data stored at Anthropic.

**Priya:** I attached our key to the support-bot workspace two hours ago. The Compliance API Activity Feed has the configuration change, but no wrap or unwrap calls.

**Tomás:** It won't ever list those. That feed covers changes to CMEK configuration, and key operations aren't in it. Our cloud's audit log is what can record every operation Anthropic performs with the key.

**Priya:** Does that log need enabling?

**Tomás:** Where it does, the setup page for that KMS lists it as a prerequisite. We're on AWS KMS, so be aware that some CloudTrail entries are expected errors.

**Priya:** Understood. Is today's traffic under our key?

**Tomás:** Possibly not yet. That workspace was already in use, so the key can take up to a day to take effect. Whatever gets written in the meantime stays under Anthropic's key. Claude Platform on AWS behaves the same way.

**Priya:** And once it takes effect, last month's files move over?

**Tomás:** No. Prior chats, files, and sessions aren't re-encrypted. They stay under Anthropic's key, and ours protects only what is written after it takes effect.

**Priya:** How do we avoid the gap for the next project?

**Tomás:** Create a new workspace and attach the key before its first request. The key then takes effect with that request, which is why Anthropic recommends a new workspace.